Step OC-3 of the tres-wallets-upload skill, part of the TRES Finance plugin for Claude Code, instructs Claude to always fetch the `ParentPlatform` enum values live from the TRES MCP schema and never to hardcode them. The call goes through the TRES MCP introspect tool:

```graphql
# Via TRES MCP introspect tool:
introspect("ParentPlatform")
```

It returns the full list of valid platform values, which Claude uses in the network dropdown and for validating wallets.